**So World Wide Technology's leadership ignored AI until Claude showed up, and that's why sellers lacked tools?**

No. Anthropic's case study of World Wide Technology (WWT) says that since 2023 the CEO has asked every executive to own a plan for growing AI in their part of the business, with about 50 leaders reviewing progress every Monday morning. That attention predates WWT's February 2026 start with Claude. The bottleneck was delivery. Building tools fell to IT, whose list was already long, and the executive push meant requests for new tools kept arriving faster than IT could build them. Sellers and sales operations usually knew which tools would make their work easier, but they had to wait for IT.